**I've been burned by deadlocks before. In the Claude Cookbook's async multi-agent orchestration recipe, can an agent that calls `wait_for_message` hang forever if nobody writes to it?**

A single wait ends after 60 seconds at most. The Python agent loop sets the agent's status on the shared message hub to "idling", then awaits that agent's `asyncio.Event` with a timeout:

```python
hub.status[name] = "idling"
try:
    await asyncio.wait_for(hub.event[name].wait(), timeout=60)
    out = "woke: new messages"
except TimeoutError:
    out = "woke: 60s timeout"
hub.status[name] = "active"
```

If a message arrives first, the tool returns "woke: new messages". If 60 seconds pass with no message, it returns "woke: 60s timeout". In either case the status goes back to "active" afterward.